**Timeline: Claude in Chrome from pilot to general release**

**2025: the pilot.** Anthropic announced Claude in Chrome as a pilot. The purpose was to test the product while strengthening defenses against prompt injection, the practice of hiding malicious instructions in websites, emails or documents so that an AI agent acts against its user's wishes.

**November 2025: the first write-up.** Anthropic first wrote about its prompt injection defenses for browser use and discussed evaluation results.

**After November 2025: further hardening.** By Anthropic's August 2026 account, Claude became substantially more resistant to these attacks over this period. Its method includes a library of attacks that keeps growing. Internal automated attackers, external red-teamers and real-world monitoring supply the entries, and each new attack that beats a current model is added so that future models and deployed safeguards learn to recognize it.

**August 26, 2026: general availability.** Claude in Chrome became available on every paid Claude plan, and Anthropic credited its defenses with giving it the confidence to take that step. Claude also gained the ability to act in the browser autonomously, with a safety classifier validating each action beforehand for safety and for fit with the user's request. The announcement included new results on Anthropic's initial evaluation, graded differently from the November ones. The grader model used in November 2025 was no longer available, so Anthropic had moved to a more capable grading pipeline combined with manual review of successful attacks, which it said produces fewer false positives.

**Ongoing.** Anthropic said in the same announcement that prompt injection "remains a moving target." Its approach defends against current attacks, but the safeguards also need to stay ahead of attackers' evolving methods. With each model release, the company said, it continues to invest in more sophisticated automated systems for attack discovery, red-teaming and building stronger classifiers.